The rollout recommendations in a reference answer from the Claude Cookbook's Retrieval Augmented Generation guide (July 2, 2024) number seven. The answer, used as the standard for grading one question in the guide's end-to-end evaluation, lists them as follows:

1. Retry logic for error handling
2. Thorough staging and testing
3. Load testing
4. Error handling and logging setup
5. A gradual rollout process
6. Documentation and training
7. Monitoring and alerting

The judge model, Claude 3.5 Sonnet, marked the pipeline's answer correct because it covered all seven.